Drive-through staff at a coffee chain tap a tablet to ask how a seasonal drink is made, then watch an empty screen while cars line up. The answer is two lines long; the complaint is how long it takes to start. Behind the tablet, every Claude API call resends the entire operations manual, uncached.

The delay being felt is time to first token (TTFT), the gap before the first piece of output arrives. Each uncached input token adds to TTFT, and it does so on every call that sends it, so the manual is paid for in waiting time with each tap. Because the first-token wait is the one that matters here, giving Claude less to read is a latency lever. The developer can remove manual sections that drink questions never use, or serve the relevant page through a tool. Such changes can add a call, so an eval decides what stays.